To prove that PingOne is provisioning one email to Claude and asserting another at login, compare two source attributes inside the Claude app's configuration. The sign-on side sits on the app's SAML or OIDC tab, under the email attribute or claim. The SCIM side is whatever maps to `emails[primary].value` or `email` under Connections → Applications → [Claude app] → Attribute Mappings. Different sources confirm the SSO/SCIM email mismatch, which affects Enterprise plans and Console organizations using SCIM provisioning.